Exposing a read-only tool from a bundled local MCP server takes a zod input schema, the annotation `readOnlyHint: true` and an async handler, all passed to `server.registerTool`. Here `ROOT` is the configured root directory, and path validation is left to the developer:

```typescript
server.registerTool(
  "read_file",
  {
    description: "Read a file's contents. Path is relative to the configured root.",
    inputSchema: { path: z.string() },
    annotations: { readOnlyHint: true },
  },
  async ({ path }) => {
    const text = await readFile(join(ROOT, path), "utf8");
    return { content: [{ type: "text", text }] };
  },
);
```

The `server` is an `McpServer` from `@modelcontextprotocol/sdk/server/mcp.js`, connected to a `StdioServerTransport` from `@modelcontextprotocol/sdk/server/stdio.js`. This pattern comes from the example in Anthropic's build-mcpb skill, in the mcp-server-dev plugin.